**My plan was to let customers sign in to my Agent SDK app with their claude.ai accounts so that usage counts against their own limits. That's fine, isn't it?**

Not without prior approval from Anthropic. Third-party developers are not allowed to offer claude.ai login or claude.ai rate limits in their products unless Anthropic has previously approved it, and that rule covers agents built on the Claude Agent SDK. Both halves of your plan fall under it: the sign-in with claude.ai accounts and the reliance on their rate limits. What you should use in its place is API key authentication. The Agent SDK Quickstart describes the API key methods, alongside installing the SDK and building a first agent.